After setting up organization webhooks for her Claude Console organization, a developer of a language-tutoring app tries to send Claude a test lesson prompt with the `ant` CLI. It doesn't work. Earlier she had signed in like this:

```bash
ant auth login --profile webhooks --scope "org:admin"
```

The sign-in explains the symptom. An `ant` CLI profile that holds only the `org:admin` scope can manage the organization, but it can't call Claude or run her usual commands. Signing in also made that profile the CLI's active one, and her other shells use the active profile too.

To get back to normal work, she switches to the profile that was active before. If that was `default`, she runs:

```bash
ant profile activate default
```

If she exported the token in this shell, she also closes the shell, or unsets `ANTHROPIC_AUTH_TOKEN` and sets `ANTHROPIC_API_KEY` again if she uses it.